**I was told the Checkly plugin for Claude is just one skill that wraps the Checkly CLI. Is that all it has?**

Not quite, because the Checkly plugin in the Claude marketplace includes two skills. The first is named `checkly`, and it is the one you heard about: it handles setting up, creating, testing and managing monitoring checks through the Checkly CLI, Checkly's command-line tool. The second is named `playwright-best-practices-for-agents`, and it deals with Playwright tests written in TypeScript or JavaScript. Both appear under "What's included" on the plugin's marketplace page, so the plugin covers monitoring checks and Playwright test practices together.